If a working key gets a 401 `authentication_error` from the Claude API when the call comes from a browser, read the message before replacing the key. An organization or workspace setting, such as HIPAA readiness or legacy zero data retention (Legacy ZDR), may be blocking browser requests, and the API reports that block as a 401 although nothing is wrong with the credential. The message in this case begins `CORS requests are not allowed for this Organization`.